A new hire inherits an MCP codebase written against the `2025-11-25` release. He is puzzled to see polling logic not just around tool calls but also around requests the server sends to the client.

That code reflects the experimental `tasks` feature of the Model Context Protocol `2025-11-25` specification. As SEP-2663 (created 2026-04-27) describes it, this feature was an alternate execution mode covering three things: tool calls, elicitation, and sampling. The party receiving a request could return a poll handle instead of blocking until the final result was ready. That breadth explains the extra polling paths he found. SEP-2663, now Final, moves tasks into an official extension where a server returns a task handle for `tools/call`, and it removes client-hosted elicitation and sampling tasks. He should check the current MCP specification and changelog before rewriting anything.